**`token_lifetime_seconds` (Claude API federation rules)**

`token_lifetime_seconds` sets how long access tokens minted via a Claude API federation rule last. It accepts values from 60 to 86400 seconds and defaults to 3600 (1 hour). The configured value is not always the actual lifetime, because minted tokens are capped by this formula, in seconds:

```
max(60, min(this value, 2 × remaining assertion validity))
```

Here the assertion is the JWT that the rule evaluates.